After merging a fix to a pricing plugin, a release engineer at an e-commerce company writes a check: if the Git commit reported for the plugin collection matches the merge, post "live for everyone" in the team chat.

That check proves less than it seems. In the Claude Enterprise Plugins API, the plugin marketplace field `last_sync_read_sha` is the commit the last synchronization read from the repository, for example `9fceb02d0ae598e95dc970b74767f19372d61af8`. It is not necessarily the commit the served versions came from. A match shows that the commit was read, so "commit read by sync" is the accurate message. The plugin's `served_version_id` is the field to consult for what members are served.

The script also needs a `null` branch, because the field is `null` for a marketplace that is not synchronized.